Farid is connecting an internal service for Claude whose API runs on many subdomains. Tired of typing hosts, he tries a lone `*` in the Claude Tag connect form and can't enter it.

The **Allowed websites** field lists the hosts a credential may be sent to, and a credential is always limited to specific hosts, so `*` alone isn't accepted. A wildcard works only as the leftmost label:

```text
*.example.com
```

That entry covers subdomains at any depth, such as `api.example.com` or `eu.api.example.com`, but not `example.com` itself. If the API also answers on the bare domain, Farid lists `example.com` as its own entry.

Letting Claude reach any host through Agent Proxy without a credential is a separate Claude Tag option, called Allow all hosts.